When a command in the `ant` CLI for the Claude API doesn't say which stored sign-in to use, the CLI has a fallback, and a bare `ant auth login` follows it too. At the start the fallback is the profile called `default`. It changes when you sign in with `--profile` or with `ANTHROPIC_PROFILE` set, because the profile named in that sign-in takes over. This fallback is called the active profile, and it is the entry that carries an asterisk in the output of `ant profile list`.